**Building and running mobile apps from Claude**

A team that wants Claude to help across a mobile app's life, from development and verification through deployment and monitoring, can find a tool for that on the Claude marketplace. Its stated scope covers the apps themselves and also the software surrounding them, all worked on with Expo. That tool is the Expo connector, and its marketplace page offers an "Add to Claude" option.